`src/lib/orchestrator.ts` is the orchestrator of The Research Desk workshop app, which is built on Claude Managed Agents. It watches the head of research session on the server side. When the head, the agent the user chats with, calls its custom tool `dispatch_analysts`, the orchestrator answers by fanning out analyst sessions; this flow relies on custom tools together with `requires_action`. The server runs one analyst session per ticker with bounded concurrency, and that logic lives in `src/lib/analysis.ts`.